**Keeping the app open, and where files are processed**

Files stored on a user's own computer are not processed on that computer when Claude uses them in a desktop-started task: the processing happens on Anthropic's servers. The route to those files is the desktop application itself, so Claude can get at them only for as long as it stays open. This is how file access works for a Cowork task that the user starts from the Claude Desktop app, Cowork being Claude's workspace for jobs such as reconciling accounts.